The **Allow "Always allow" for connector tools** setting in Claude Cowork governs whether members can skip per-task approval for connector tools that make changes, and it exempts a read-only tool only when the connector annotates that tool as read-only. Most custom connectors don't annotate their tools, so the setting gates every tool on those connectors. This holds on Team and Enterprise plans where Chat and Cowork are separate options.